Halfway through filling out a supplier form, Claude's clicks stop landing where they should. The shop owner who set up the task has a browser crowded with coupon finders and other add-ons, and he has been putting off browser updates for months.

When actions in Claude in Chrome aren't working correctly, three fixes apply, and two of them match his setup. First, he should make sure that he is running the latest version of Chrome. Second, he should disable other extensions that might interfere with how the webpage is interacted with. Third, he can refresh the page and start the task again. Claude in Chrome is the browser extension available on the Pro, Max, Ultra, Team, and Enterprise plans.